`cmek_key_disabled` and `sandbox_egress_restricted` are the two specific error codes that Get Project Tags can return. The first arrives with HTTP status 400 and the second with HTTP status 403. Each appears as the value of `error.details.error_code` in the response body. General HTTP errors are also possible from this Claude Admin API endpoint, which is in beta for eligible Claude Enterprise organizations.